Before building a dashboard, Tomasz, a platform engineer at a Claude Enterprise organization, wants one terminal command proving that his new key can see where the company's Plugins are kept. He assumes he must compose a JSON payload first.

He doesn't. List Plugin Marketplaces, part of the Claude Plugins API, is a GET request that works with no request body and no query parameters:

```bash
curl https://api.anthropic.com/v1/organizations/plugin_marketplaces \
    -H 'anthropic-version: 2026-10-21' \
    -H "Authorization: Bearer $ANTHROPIC_API_KEY"
```

The key can be an Admin API key with the `read:plugins` or `read:org_audit` scope; one with no organization of its own must also pass `organization_id`. The call returns up to 20 plugin marketplaces, the default `limit`. The API serves Claude Enterprise organizations only, excluding Claude Platform (Claude Console) organizations and those with HIPAA readiness enabled.